**I'm still learning CSS, and I assumed Claude.ai only writes the code, so I'd end up pasting layouts I don't understand. Is that how it goes?**

It doesn't have to be. Anthropic's article "Build responsive web layouts" (October 10, 2025) says Claude.ai can also be asked to explain why a particular responsive approach works. Its suggested prompt is "Why use flexbox with flex-wrap instead of CSS Grid for this navigation?"

According to the article, Claude.ai answers by breaking down the trade-offs between layout methods: browser support considerations, layout flexibility, and when each approach makes sense for a given use case. Anthropic presents this as a way to build an understanding of the underlying principles rather than just copying patterns.